The `content` list of a `user` message in Claude's Messages API can hold image blocks alongside `text` blocks. An image block has `"type": "image"` and a `source` object, and that object carries a `type` of its own: `"base64"`, `"url"` or `"file"`. Of these three values, Amazon Bedrock and Claude Models on Google Cloud (Google managed) accept `"base64"` alone. This user message, written as a Python dictionary, pairs an online image with a question; `image_url` holds the image's address.

```python
{
    "role": "user",
    "content": [
        {"type": "image", "source": {"type": "url", "url": image_url}},
        {"type": "text", "text": "What does this sign say?"},
    ],
}
```